Where the model of a Claude Managed Agents agent on Amazon Bedrock runs depends on the first part of its identifier. Prefixes such as `us.`, `eu.` and `global.` select the location, so `us.anthropic.claude-sonnet-5-5` carries its geography in `us.`. An identifier of this form is called an inference profile ID. To switch an existing agent to one, pass it in the `model` field of a beta Update Agent request, either directly as the string value or inside an object under the key `id`, as in `{"model": {"id": "us.anthropic.claude-sonnet-5-5"}}`.